A managed IT provider looks after Claude accounts for a dental-lab chain and for a small app studio. Its developer has drafted a config file with a `host` field per customer, assuming that each kind of account lives at its own address.

That field can go. The Admin API is one set of endpoints, and all of them sit under the same base URL:

```
https://api.anthropic.com/v1/organizations/
```

Two other things do vary per customer. The first is the credential: Claude Console (Claude Platform) organizations and Claude Enterprise (claude.ai) organizations authenticate with different Admin API keys. The second is the subset of endpoints each may call. The lab chain, on Claude Enterprise, can reach groups and custom roles but not workspaces. The app studio, on Claude Console, has the reverse. Members and invites work for both. The config should therefore record each customer's organization type and key.